The owner of a small shop receives a customer's 3D file in STEP format with no drawing, and the file gets read without any CAD program. He needs the record of the part to be honest about how it was read.

The claude-for-manufacturing plugin's geometry estimate, an internal description of the part as the plant would make it, handles a STEP or other 3D file with no drawing as path C1. When the STEP file is read without CAD, the estimate sets `drawing_revision_priced_to` to null because there is no drawing, `origin` to `customer_step`, and `cad_backend` to `none`. The document integrity result is `not_applicable`, and its detail notes that the STEP was read as text without CAD and is unverified.

```yaml
geometry_path: C1
drawing_revision_priced_to: null
model: { origin: customer_step, cad_backend: none, document_integrity: { result: not_applicable, detail: "STEP read as text without CAD (unverified)" } }
```